**A tool that appears in one run and not the next**

Ibrahim coordinates work between several Claude Code sessions while building an online store. His subagent's instructions tell it to call `ListAgents`. In one run the tool is available, and in another run of the same subagent it is missing.

`ListAgents` passes through the subagent tool filters like any built-in tool. A subagent running in the foreground inherits it, provided that cross-session messaging is enabled in the session. A subagent running in the background doesn't keep it, and background is the default for Claude Code subagents.

Adding `ListAgents` to the `tools` field doesn't help a background run, because the background filter also applies to listed tools, and the removal reports no error unless the list resolves to nothing. Ibrahim checks two things before relying on the tool: that the subagent runs in the foreground, and that cross-session messaging is enabled.